**Code review: caching a long document in a cited request (Claude API, Python SDK)**

The change under review adds prompt caching to a Messages API call that uses citations, which are pointers from Claude's answer to document passages. The application asks repeated questions about one long text, held in `long_document`, which must reach the minimum cacheable length.

```python
client = anthropic.Anthropic()

response = client.messages.create(
    model="claude-opus-5-6",
    max_tokens=1024,
    messages=[
        {
            "role": "user",
            "content": [
                {
                    "type": "document",
                    "source": {
                        "type": "text",
                        "media_type": "text/plain",
                        "data": long_document,
                    },
                    "citations": {"enabled": True},
                    "cache_control": {"type": "ephemeral"},
                },
                {
                    "type": "text",
                    "text": "What does this document say about API features?",
                },
            ],
        }
    ],
)
```

**Compatibility: approved.** Citations work alongside prompt caching, and also alongside token counting and batch processing.

**Placement: approved.** Both `citations` and `cache_control` sit on the same top-level `document` block, with the question following in a `text` block. Later requests that use the same document benefit from the cached content.

**Author's question: can the returned citation blocks be cached too?** They cannot be cached directly. Caching applies to the documents that those citations reference, which this change already handles.

**Author's question: will sending earlier cited answers back inflate input?** The `cited_text` field is not counted toward input tokens when it returns in a later turn. It was not counted toward output tokens when first produced either, because the model emits citations in a standardized format and the quoted text is filled in by parsing.